**My shell is rusty. Can someone explain how the MCP tunnel release check is put together?**

This script verifies a Claude Enterprise MCP tunnel release with cosign 3 or later, in bash or zsh:

```bash
(
  set -- \
    --certificate-identity-regexp '^https://github\.com/anthropics/(mcp-gateway|tunnel)/\.github/workflows/publish\.yml@refs/heads/main$' \
    --certificate-oidc-issuer https://token.actions.githubusercontent.com
  for REF in \
    us-docker.pkg.dev/anthropic-public-registry/charts/tunnel@<chart-digest> \
    us-docker.pkg.dev/anthropic-public-registry/images/tunnel-gateway@<gateway-digest> \
    us-docker.pkg.dev/anthropic-public-registry/images/tunnel-client@<client-digest>
  do
    cosign verify "$@" "$REF" > /dev/null &&
      cosign verify-attestation --type slsaprovenance1 "$@" "$REF" > /dev/null &&
      echo "Verified $REF" || exit 1
  done
)
```

`set --` stores the identity and issuer flags so that both cosign calls reuse them as `"$@"`. For each reference, `cosign verify` checks the signature and `cosign verify-attestation` checks the provenance. Both must succeed for `Verified` to print. A failure triggers `exit 1`, which ends the parenthesized subshell. Take the digests from the MCP tunnel releases page, and expect three `Verified` lines.